During a morning check, an on-call engineer named Hiro sees that one of his company's organization webhook endpoints is switched off. He wants to know whether a teammate did it on purpose or whether Anthropic did.

The answer is in the Claude API's beta call `GET /v1/organizations/webhooks`, which needs the header `anthropic-beta: webhooks-2026-10-07`. Every endpoint in the list has a `disabled_reason` string that gives the reason Anthropic disabled the endpoint automatically. The string is empty in two cases: the endpoint is enabled, or it was disabled from the customer's own side.

Hiro therefore reads it together with `state`, the field that says whether deliveries are sent. A `state` of `"disabled"` with text in `disabled_reason` points to an automatic action by Anthropic. A `state` of `"disabled"` with an empty string points to his own organization. An empty `disabled_reason` alone does not prove that the endpoint is enabled.